**`items.traces.enabled`**

`enabled` is the Boolean in the `traces` block of each item that the Anthropic Terraform provider's `anthropic_telemetry_destinations` data source returns. It is read-only and reports whether the telemetry destination receives traces. A false value doesn't wipe the destination's configuration: a destination whose `enabled` is false keeps its other settings.

```
items.traces.enabled   # Boolean: whether the destination receives traces
```